**Product manager here. For the data-location slide in our deck: when we offer Enterprise Frontier Safeguards through Amazon Bedrock, how many places can an end customer's data land?**

Three. On an Enterprise Frontier Safeguards (EFS) platform, meaning a company that serves Claude to its own end customers through Bedrock, the location depends on whether the end customer is eligible and on who holds the S3 bucket and KMS key. The reviewer of Safety Cases follows the storage:

| End customer | Storage | Safety Case reviewer |
| --- | --- | --- |
| Eligible, platform holds bucket and key | Platform's bucket | Platform |
| Eligible, end customer holds bucket and key | End customer's bucket | End customer |
| Not eligible | Amazon's storage | Amazon |

The third row applies to every end customer who isn't eligible. Your decision as the platform is between the first two rows, made for each eligible customer.